**There's a little "Account managed by AWS" label in my Claude Console. What's it telling me?**

That indicator, shown in the bottom-left of the Claude Console sidebar, appears when you've signed in through the AWS Console. It means the Claude Console is scoped to your Claude Platform on AWS organization, the Anthropic organization that was provisioned for your AWS account at sign-up.

The label is handy if your company also has a first-party Anthropic organization, because the two are separate and both are managed in the Claude Console. Glance at the bottom-left corner before changing a setting such as a spend limit. When **Account managed by AWS** is there, you're working in the Claude Platform on AWS organization.